Development time dropped from weeks to days when detailed healthcare specifications were turned into working features with Claude Code, according to Anthropic's case study on Medgate. The work took place during the telemedicine company's pilot, in which its consulting partner OWT brought Claude Code into the development workflows and concentrated on the core implementation processes.